**Requesting one day of user activity, and how fresh it is**

Per-user activity for a Claude Enterprise organization usually trails by about one day, with the exact delay depending on the query, and the numbers can shift by a few percent in the days afterward. Asking for a day that is not ready produces an error that states the latest available day. History begins at 2026-01-01. To select one UTC day within those bounds, pass it in YYYY-MM-DD form as the `date` query parameter of List User Activity, the beta Claude API endpoint `GET /v1/organizations/analytics/users`, using a key with the `read:analytics` scope.